Requests from a customer whose approval has ended can be refused even in the workspace without Enterprise Frontier Safeguards (EFS), so rerouting them there is no guarantee of service. For that reason, a platform on Claude Platform looks at how customers without EFS are served before it reroutes anything. A customer with their own bucket also gets asked in advance. The refusal check and the question to the customer are the opening steps of moving traffic off EFS.